`computer_20251124` is a beta version of Claude's computer use tool, enabled by the `computer-use-2025-11-24` header. It works with these models:

- Claude Fable 5.1 and Claude Fable 5
- Claude Mythos 5.1 and Claude Mythos 5
- Claude Opus 5, Claude Opus 4.8, Claude Opus 4.7, Claude Opus 4.6 and Claude Opus 4.5
- Claude Sonnet 5 and Claude Sonnet 4.6

Amazon Bedrock accepts it on several more models.